To filter, group, create and plan issues from one place, a user of Canopy, a JIRA-like project management app, would work from a single header row. It holds a quick text filter, a dropdown that groups issues by None, Epic, Assignee or Priority, a button for creating an issue, a button that opens sprint planning, and bulk actions shown once items are selected. This is the header of the backlog view, as specified in `prompts/canopy/BUILD_PLAN.md`, the Canopy build plan kept in Anthropic's archived repository anthropics/riv2025-long-horizon-coding-agent-demo on GitHub.